**`decline` versus `cancel` in MCP elicitation**

`decline` and `cancel` are the two MCP elicitation actions that end a form without a submission. Elicitation is the feature through which a server asks the user for structured input during a tool call. The elicitation reference of Anthropic's `build-mcp-server` skill advises treating the two differently if it matters. Its reason is that `decline` is intentional, since the user explicitly said no, while `cancel`, a dismissal by escape or clicking away, might be accidental.